**Walkthrough: an offboarding job that timed out**

A customer cancels their subscription, and a Python job ends their Linked billing connection (Claude Platform OAuth, beta). The connection is the record that ties the customer's Claude organization to their user profile in yours. The job stored its ID at link time, so it sends `connection_id`, the field to use when you have the ID. It ends that one connection. The request authenticates with the app's client ID and a client assertion, a JWT read from the file that `CLIENT_ASSERTION_FILE` names. The `httpx2` library comes with the Anthropic SDK.

```python
import os
from pathlib import Path

import httpx2

assertion_file = Path(os.environ["CLIENT_ASSERTION_FILE"])

response = httpx2.post(
    "https://auth.claude.com/v1/oauth/revoke",
    json={
        "connection_id": "ocon_01HV9Z",
        "client_id": "clid_01ABcDeFgHiJkLmNoPqRsTuV",
        "client_assertion_type": "urn:ietf:params:oauth:client-assertion-type:jwt-bearer",
        "client_assertion": assertion_file.read_text().strip(),
    },
    timeout=10,
)
if not response.is_success:
    raise RuntimeError(f"Revoke failed: {response.status_code} {response.text}")

print(response.json()["revoked_connection_ids"])
```

The first run times out before a response arrives, so the job runs again, which is safe for a request that sends `connection_id`. The second run prints `[]`. Since `revoked_connection_ids` lists only the connections that this request ended, an empty list says it found none to end. Usually the connection had already ended or the ID was unknown, and the list can't tell those apart. The job therefore confirms by checking whether the customer is linked.

Had the ID been missing, the job could have sent `user_profile_id` in its place. That ends every connection of the app on the profile, even one the customer made after the IDs were stored.

The team expects a little trailing usage. New requests that bill the customer typically stop within about 10 seconds, and any request that is already running finishes at the customer's expense.